A nonprofit's only staff attorney has no budget for a commercial subscription to regulatory updates. He follows US federal agencies and asks whether a monitoring tool is any use without one.

According to the cold-start-interview skill of the `regulatory-legal` plugin (anthropics/claude-for-legal), it is. The Federal Register API is a free public endpoint that is always available and does not require an MCP connector. The skill says the plugin's core features work with free feeds, meaning the Federal Register API, and file access alone.

For material that he obtains elsewhere, manual paste-in always works, and the skill states that Federal Register plus manual paste covers US federal coverage. A paid feed is optional. Connecting one adds enrichment and alert import to what the free route provides.